Three researchers at a core facility's help desk each ask where a gene is active. The first wants matrices for a chosen cell type to train a model, the second studies immune cells in mice, and the third maps brain regions.

Anthropic's Claude Science groups three skills under expression and single-cell, and each matches one request once enabled. The `cellxgene-census` skill uses CZ CELLxGENE Census to filter 125M+ cells by type, tissue, or disease and pull expression matrices straight into scanpy or PyTorch. The immunologist needs `immgen-database`, which uses ImmGen to check a gene's expression across mouse immune cell populations. For the brain mapper, `allen-brain-database` queries the Allen Brain Atlas for gene expression, connectivity, or spatial transcriptomics across mouse and human brain regions.